Yusuf has just finished registering his agricultural software startup in the Claude Console. He is the only person in the account. His two engineers and his bookkeeper need access, and no way to pay has been entered yet.

Because Yusuf signed up to create the Console organization, he is its Primary Owner, and both tasks are open to him. On the Members page at platform.claude.com/settings/members, he can invite members and assign roles such as Admin, Billing and Developer. He might give the engineers the Developer role and the bookkeeper the Billing role.

Payment is handled on a different page. Yusuf adds a payment method on the Billing page at platform.claude.com/settings/billing.